**Q: I've always understood that an SSH Code session in Claude Desktop on 3P doesn't begin, and the host gets nothing from us, until the first message is sent. Still accurate?**

Starting at the first message is how versions before 20.3155.0 behave, for both SSH and WSL Code sessions. In Claude Desktop 20.3155.0 or later, Code sessions over SSH and in WSL can start early, while the user types the first message. This happens in a folder that the user already trusts and, for SSH, on a host that Claude Desktop is connected to.

The consequence for SSH is that the host then gets your organization's inference credential even if the user never sends the message. No configuration key turns the early start off.